"Denies chest pain", "Prior DVT", "Mother with emphysema", "Rule out alpha-1 antitrypsin deficiency", "Monitor for pneumonia" and "DLCO not performed" are phrases from one fictional pulmonary consult. They illustrate, in order, a denied symptom, a past condition, a relative's condition, a diagnosis to exclude, a conditional warning and a test that was not done. Wording like this is covered by three assertion axes (`presence`, whether a finding is there; `temporality`, when it applies; `experiencer`, whose it is) and by explicit nulls that carry a reason. Both mechanisms belong to clinical-note-extract, the skill in Anthropic's anthropics/healthcare repository that bundles this synthetic note.